**Working while agents run, and turning off slash commands, in Claude Code**

Letting a user keep working while agents run was the aim of background agent support, which Claude Code gained in version 2.0.60. Two smaller needs were met in that same version. To start Claude Code with every slash command turned off, the user passes a command-line flag:

```bash
claude --disable-slash-commands
```

To show which model was involved in a commit, the "Co-Authored-By" commit message began to include the model's name.